**Terminal-safe output in the MCP Inspector CLI**

Terminal-safe output means that everything the MCP Inspector CLI prints from a server has its control characters neutralized. This covers tool and server names, descriptions, results, resources and error messages. In human-readable text, control characters are replaced with visible stand-ins, so ESC shows as `␛`. In JSON output they are escaped as `\uXXXX`, and the parsed JSON is unchanged. As a result, a server can't rewrite the terminal, set the clipboard or spoof the window title.